**Questions and answers: lesson structure in the `k12-lesson-plan-creation` science reference**

*What decides the shape of a science lesson in this Anthropic skill?*
Grade band is the primary structural branch. The 9–12 band features mathematical modeling, extended investigations and societal/ethical dimensions. The 6–8 band integrates disciplines and uses quantitative reasoning and formal argumentation. Grades 3–5 are transitional, introducing written Claim-Evidence-Reasoning (CER) with mechanistic models and simple data analysis. K–2 rests on concrete phenomena, teacher-facilitated sensemaking, and oral and drawn models.

*How is K–2 time divided?*
Investigation is the longest phase at 15–20 minutes. Launch Phenomenon (5–10 min) comes before it. Sensemaking Discussion (10 min), Model/Representation (5–10 min) and Exit Ticket (3–5 min) follow it in that order.

*Who supplies the explanation in K–2?*
Students do. The teacher facilitates the discussion from their observations without revealing the answer. Students then draw a model of both the visible parts and the parts they infer, and the exit prompt is "Draw what you think is happening and tell me why," answered by drawing or orally.

*What changes for a teacher who uses the OpenSciEd (OSE) curriculum?*
For such "OSE-confirmed" teachers, Claude is told to add OSE format and language to the grade-band structure. Targets are phrased "Students will figure out…" or "Students will use [SEP] to [DCI/CCC]". The driving question is posted and returned to at the close, consensus model revision is the primary way of building explanations, and CER is the formative writing structure. A tracking board or "what we know / what we're still figuring out" is updated each lesson. K–2 students update a class consensus model on the wall.

*What applies to every science lesson?*
Each needs at least one visual scaffold with a teacher-facing rationale, and realistic overall and per-phase timing that avoids overload.